The `path` field of a Claude Code `github` marketplace entry gives the marketplace file's path in the repository. For owner-wildcard entries (`"<owner>/*"`, v2.1.223 or later) in the `strictKnownMarketplaces` allowlist, `path` is handled more loosely than under the exact-entry rules. An entry that includes a `path` requires that exact value, but an entry that omits it matches any path inside the repository. In the `blockedMarketplaces` blocklist, an owner-wildcard entry with no `path` blocks all paths of the repositories it matches.